A timer started when a request begins, and set to fire 4 minutes later, is how Anthropic's tests carried a 5-minute prompt cache across idle time on the Claude API. When it fired, the client sent the same prefix again with `max_tokens: 0`. This call is the keep-alive request. It only protects the cache if it gets through: on Claude Fable 5.2, every keep-alive request that the client abandoned was followed by an expired cache and a fresh write of the prefix on the next one.